`client.files().download(fileId)` retrieves the output of an Agent Skills run in the Anthropic Java SDK. The Claude API request that comes before the download is assembled from three types: `ContainerParams`, `SkillParams` and `CodeExecutionTool20260521`. Agent Skills is a non-beta feature in Java, so that request is sent with `client.messages()` and not `client.beta().messages()`.

```java
client.files().download(fileId);
```